**Claude Code on Microsoft Foundry: API key or Entra token, and which wins?**

*We've used a Foundry API key so far. If I also supply a Microsoft Entra access token, I assume the key still gets used?*

The token wins. Claude Code has an environment variable for each kind of Microsoft Foundry credential. `ANTHROPIC_FOUNDRY_API_KEY` holds an API key. `ANTHROPIC_FOUNDRY_AUTH_TOKEN` holds a bearer token, such as a Microsoft Entra access token, which Claude Code sends as the `Authorization: Bearer` header.

`ANTHROPIC_FOUNDRY_AUTH_TOKEN` takes precedence over `ANTHROPIC_FOUNDRY_API_KEY`, and also over the Azure default credential chain. With both variables set, Claude Code authenticates with the token:

```bash
export ANTHROPIC_FOUNDRY_AUTH_TOKEN="<entra-access-token>"
claude
```

To go back to the key, run `unset ANTHROPIC_FOUNDRY_AUTH_TOKEN` in that shell before launching `claude`.